**Counting turns is a poor way to detect permission**

Suppose an application reasons, "Claude proposed a refund, a `user` message followed, so the user agreed." That logic breaks when Claude has ended its turn with a slow call still pending. The next `user` message may contain nothing except the finished call's `tool_result` block, placed there by the application's code. Nobody typed it, so a refund call in the response that follows hasn't been approved by it. This situation comes from async tools on the Claude Messages API, which let an application deliver late results that way.